**Searching for how to tag claude.ai projects by department turned up something called the Claude Tag API. That's the one, right?**

No, the similar name is misleading. The Claude Tag API changes Claude's settings in Slack, and those settings have no relation to project tags. What you're after is project tags, a beta feature for Claude Enterprise organizations. A project tag is a label on a claude.ai project, such as `team` set to `legal`, which reports use to group usage and cost, and your systems set it through the Admin API. Reach for the Claude Tag API when the thing you want to change is how Claude is configured in Slack.